Two people see the same Claude Code message, `commands path escapes plugin directory: ./../shared.md`, and notice a command missing from a plugin. Omar only installed the plugin. Grace wrote it.

The error means a component path leads outside the plugin directory or couldn't be confirmed inside it, so Claude Code dropped that path and loaded everything else. Omar doesn't maintain the plugin, so his step is to report the message to its author.

Grace repairs it. For a path the plugin declares, she moves the referenced file inside the plugin directory and points to it with a relative path that starts with `./`, such as `./commands/deploy.md`. She also looks for symlinks. If the path itself, or a folder above it inside the plugin, is a symlink leading outside the plugin, she replaces that symlink with a copy of what it points to.